**Q: When Claude Code is in a worktree session, what can my status line show about it? I'd like to see the branch I came from too.**

While the session is in a worktree session, the JSON that Claude Code sends to your status line script on stdin carries five `worktree` fields:

- `worktree.name`: the name of the active worktree
- `worktree.path`: the absolute path to the worktree directory
- `worktree.branch`: the worktree's git branch name, for example `"worktree-my-feature"`
- `worktree.original_cwd`: the directory Claude was in before entering the worktree
- `worktree.original_branch`: the git branch checked out before entering

`worktree.original_branch` is the one that tells you where you came from. Both branch fields, `worktree.branch` and `worktree.original_branch`, are absent for hook-based worktrees, so give your script a fallback for that case.